**Our platform team gave us a Bedrock token instead of AWS keys. How do I use it from the Anthropic Java SDK?**

You have two options with `BedrockBackend`, imported from `com.anthropic.bedrock.backends`. Either put the bearer token in the `AWS_BEARER_TOKEN_BEDROCK` environment variable and call `fromEnv()`, or hand the token and region to the backend builder in code:

```java
import com.anthropic.bedrock.backends.BedrockBackend;
import com.anthropic.client.AnthropicClient;
import com.anthropic.client.okhttp.AnthropicOkHttpClient;
import software.amazon.awssdk.regions.Region;

void main() {
    // Option 1: token comes from AWS_BEARER_TOKEN_BEDROCK
    AnthropicClient client = AnthropicOkHttpClient.builder()
        .backend(BedrockBackend.fromEnv())
        .build();

    // Option 2: token passed in code
    client = AnthropicOkHttpClient.builder()
        .backend(BedrockBackend.builder()
            .apiKey("your-bearer-token")
            .region(Region.US_WEST_2)
            .build())
        .build();
}
```

The builder method that takes the token is named `apiKey`. Both clients call Claude on Amazon Bedrock's `bedrock-runtime` endpoint, authenticating with the bearer token in place of AWS credentials.